`agents`, `environments`, `sessions`, `vaults`, `deployments` and `deployment_runs` are the six namespaces under `client.beta` on which the Anthropic SDK sets `managed-agents-2026-04-01` by itself. That header is needed because Claude Managed Agents is still in beta, and on these six the developer does nothing to send it. The list does not include `client.beta.files`, so a file listing filtered by `scope_id`, which requires the header, must pass it explicitly.

```
client.beta.{agents,environments,sessions,vaults,deployments,deployment_runs}.*
```